A manufacturer's finance developer is automating internal chargebacks for Claude Enterprise. Every cost row shows two different figures, and she must pick one to bill departments.

The Usage and Cost Analytics API's beta cost report by claude.ai project and project tag gives both in each row's `cost` object, as decimal strings in cents:

* `amount` is the cost after discounts and before any credits. This is the one for charging departments, although it might not match the invoice.
* `list_amount` is the cost at list prices.

For a row with `amount` of `"86400.000000"` and `list_amount` of `"96000.000000"`, she charges the department $864.00 USD.

One more condition affects what the numbers cover. On a seat-based Enterprise plan, neither amount includes usage that seats cover, so a department's row leaves that usage out of both figures.